Members cannot pass skills to colleagues by default once the HIPAA configuration is applied to Claude Code (local mode) and Claude Cowork (local mode) in a Claude Enterprise organization. An Owner can allow it in Organization settings > Plugins & skills, "Policy" tab, but shared skills stay outside Anthropic's Business Associate Agreement (BAA) whoever receives them. The control depends on the audience: a single member or the entire organization needs skill sharing turned on, while a group needs Share with groups.